**Q: I updated our Claude Desktop policy for the move from our cloud provider to Claude Enterprise. That covers the Code sessions too, right? It's all one config?**

No, there are two configurations. Claude Code has managed settings of its own, kept apart from Claude Desktop's configuration, and reviewing them is a separate step of the migration to Claude Enterprise.

On Windows, for example, Claude Code's managed settings can be in any of these places:

- the `Settings` value under `HKLM\SOFTWARE\Policies\ClaudeCode`
- `managed-settings.json` in `C:\Program Files\ClaudeCode\`
- the `managed-settings.d` folder in `C:\Program Files\ClaudeCode\`

Claude Desktop's own policy uses a different registry key, `HKLM\SOFTWARE\Policies\Claude`. When you go through the Claude Code settings, look for `forceLoginMethod`, `forceLoginGatewayUrl` and `allowedProviders`, because those keys affect how Code sessions and tasks work in Claude Enterprise.